**Progress reports only for tools you define**

A sailing route planner has Claude call a slow weather-routing tool and wants to reply "still computing" first, with the route following later. After a refactor, the tool's definition is missing from the request, and the Messages API returns this 400 error:

```text
messages.2.content.0: a `tool_result` can set `status: "running"`, or follow an earlier result of the same call, only when the call's tool is a custom tool that the request defines.
```

With async tools, two things are reserved for custom tools that the request itself defines: marking a result as running, and sending another result for a call that already has one. For any other tool, the request is rejected. Here, the fix is to include the routing tool's custom definition in the request again.